A migration script for a podiatry group's records database is failing on certain rows. The developer would like Anthropic's coding tool to read those rows and work out why. If that is off limits, he plans to paste them into the Claude app on his personal paid plan.

Neither route is covered. The company has HIPAA readiness, Anthropic's arrangement for processing protected health information (PHI) on the Claude API under a Business Associate Agreement (BAA). That arrangement excludes Claude Code, and it excludes the Claude consumer plans: Free, Pro, Max, and Ultra.

He can work on the script in Claude Code with made-up rows that reproduce the failure. If real records must be analyzed, they go through the Claude API (`api.anthropic.com`) from the HIPAA-enabled organization, using features listed as eligible in the feature eligibility table and covered by the signed BAA.